**Purposes, tests and carve-outs compared**

The worker-classification skill in Anthropic's employment-legal plugin (claude-for-legal repository) keeps three things apart when it analyzes a proposed engagement: the legal purpose a classification serves, the test that governs it, and the exceptions that may apply to the test.

| Concept | What the skill lists | What Claude is told to do |
|---|---|---|
| Purpose | Federal payroll tax, FLSA wage/hour, state wage/hour, unemployment insurance, workers' compensation, benefits eligibility | Run each purpose on its own track |
| Test | ABC test, economic-realities test, common-law right-to-control test, a hybrid, or a purpose-specific statutory test | Research which test or tests are currently operative |
| Carve-out or exception | B2B (business-to-business contracting relationship), professional services, construction, referral-agency | Identify any that may apply |

Purposes get separate tracks because, according to the skill, they are often governed by different tests and the answers can diverge. The test for federal payroll tax may not be the one that governs state wage/hour, unemployment or workers' compensation.

The five kinds of test are ones that the skill says jurisdictions commonly use, and a jurisdiction may use more than one of them. Naming the kinds does not settle which one applies. Step 2 of the workflow has Claude research the operative test for the jurisdiction and purpose identified at intake, cite the controlling statute, regulation or case, record each rule's effective date and any recent amendment, and verify currency. When Claude is uncertain about the current law in a jurisdiction, the instruction is to flag the point for attorney verification and leave an unconfirmed test unstated.

The carve-outs in the table are examples, so the research may turn up others.